When a Claude Code API call times out, the server may never return a `request_id`, but the failure can still be identified in OpenTelemetry data. On first-party API connections, Claude Code creates a UUID on the client, sends it in the `x-client-request-id` header, and records it on `api_request` and `api_error` events to pair each request with its response. Third-party provider backends, some background requests and non-streaming fallback retries lack it. The attribute is named `client_request_id`.